**Q: I tell new teammates on Windows never to hit Enter when Claude Desktop asks about folder access, since it cancels and the message goes nowhere. Still good advice?**

It no longer describes what happens. When you send a message with a folder, Claude Desktop shows a question about folder access. Version 20.24353.0, released on 2027-01-05, changed that question so that pressing Enter allowed the folder on both Windows and macOS.

Your memory of the older behavior is right for Windows: Enter used to cancel, and the message wasn't sent. Teammates on v20.24353.0 should know that the key now grants access, so anyone who used Enter as a quick way to back out on Windows will allow the folder instead.